**Q: What should a general-purpose workflow in CLAUDE.md make Claude Code think about before it touches anything?**

Four questions, according to Anthropic's guide to CLAUDE.md files (November 25, 2025). CLAUDE.md is the project context file that Claude Code reads into each conversation, and the guide says a solid default workflow written there addresses these before changes are made:

1. Is this a question about current state that requires investigation first?
2. Does this need a detailed plan before implementation?
3. What additional information is missing?
4. How will effectiveness be tested?

Together they cover investigation, planning, gaps in information and testing. The guide offers them as a default, alongside more specific workflows for particular kinds of task, because unplanned code changes create rework.